Diego answers customers for a regional internet provider, and he already knows what to tell the woman whose installation was postponed twice. The hard part is the wording. A reply to a frustrated customer reads differently from a routine confirmation, and what suits one channel may not suit another.

For the writing itself, he can turn to the Customer Support plugin for Claude. The plugin drafts professional responses tailored to two things: the situation and the channel, which is the medium through which the reply goes out. Its command for this is `/draft-response`, which writes customer-facing replies. Diego runs `/draft-response` for the postponed installation, and Claude produces a draft reply suited to that customer's circumstances and to the channel that he is answering in.